Some singers at a karaoke bar get into the song-queue app with their Claude accounts and others are refused, right after the app's admin changed the signing algorithm. Mixed results at that moment match how Sign in with Claude (beta) behaves. Switching an app's **ID token signing algorithm** to RS256 in the Claude Console takes effect within 2 minutes, and until then any given ID token might be signed with ES256 or with RS256. A library that accepts only one algorithm might reject a sign-in during that time. Where the library allows it, the app should accept both algorithms across the switch. If the karaoke app's library can handle only RS256, the developer should expect that some sign-ins might be rejected until the switch has taken effect.